**Two GitHub changes first, then the switch, then cleanup**

Flipping the off switch is the third of four steps when you retire Claude's approval check from GitHub pull requests. Two GitHub settings come ahead of it: first look at how stale approvals are handled, then take the check off the required list. After the switch, which you apply to a repository, a GitHub organization or your Claude organization, one job remains: dismissing the approving reviews that Claude left on open pull requests. This sequence is the shutdown order for Claude Approvals.